**Q: What exactly is a Claude Skill?**

A Skill is a folder. It holds instructions, scripts and resources, and Claude discovers and loads it dynamically when its contents are relevant to the task at hand. In its March 5, 2026 guide "Skills explained," Anthropic suggests thinking of Skills as specialized training manuals, each giving Claude expertise in a specific domain. The range Anthropic names runs from technical work, such as handling Excel spreadsheets, to organizational knowledge, such as following a company's brand guidelines.